`pushMessages()` in PHP and `runner.params[:messages]` in Ruby serve the same goal under the Claude SDK's beta tool runner, a `tool_result` block marked with `cache_control`, from opposite sides. The PHP method replaces the runner's automatic append with results the application built. The Ruby array is edited after the runner has already appended its own results.

```php
$runner->pushMessages(
    ['role' => 'assistant', 'content' => $message->content],
    ['role' => 'user', 'content' => $toolResults],
);
```

```ruby
tool_results_message = runner.params[:messages].last
# then, for each :tool_result block in its content:
block[:cache_control] = {type: "ephemeral"}
```